A white-label quiz builder gives each client company its own workspace and wants each client's role confined there. Claude Platform on AWS supports this per-customer workspace isolation with a two-statement IAM policy:

```json
{
  "Version": "2012-10-17",
  "Statement": [
    {
      "Effect": "Allow",
      "Action": "aws-external-anthropic:*",
      "Resource": "arn:aws:aws-external-anthropic:us-west-2:123456789012:workspace/wrkspc_01AbCdEf23GhIj"
    },
    {
      "Effect": "Allow",
      "Action": "aws-external-anthropic:CallWithBearerToken",
      "Resource": "*"
    }
  ]
}
```

The first statement opens the service's actions on that one workspace ARN. The second permits API key authentication, which needs `Resource: "*"` because `CallWithBearerToken` does not bind to a workspace ARN; SigV4-only roles omit it. Neither statement grants `AssumeConsole`, the action for opening the Claude Console. It likewise does not bind to a workspace ARN, and a role limited to one workspace should not have it.